# Design note: one administration tool for Console and Claude Enterprise organizations

**Goal.** An internal tool will manage two Anthropic organizations, a Console organization and a Claude Enterprise organization, and will show spend limits where it can.

**Scope.** The tool builds on the Admin API, served from `https://api.anthropic.com/v1/organizations/*`. That API administers the organization and has no part in sending messages. Its reach includes members and roles, invites, workspaces and their members, API keys, service accounts, workload identity federation (WIF), customer-managed encryption keys (CMEK), and reports on rate limits, usage and cost. End-customer user profiles belong to a separate API and are out of scope for the tool.

**Enterprise module.** Current SDK releases place the Claude Enterprise endpoints under the beta accessor `client.beta.organization`:

| Need | Accessor |
| --- | --- |
| Claude Enterprise Analytics API | `.analytics` |
| RBAC (role-based access control) groups | `.rbac_groups` |
| RBAC roles | `.rbac_roles` |
| Spend limits | `.spend_limits` |

An `sk-ant-admin` key is not the credential for this module. The Enterprise organization's primary owner has to create a scoped key in claude.ai, carrying the scopes that match these calls. The screen that displays custom roles depends on `read:members`, so the request to the owner names that scope.

**Spend limits on the Console side.** An early-access preview allows some Console organizations to call `.spend_limits` using their admin credential in place of a claude.ai scoped key. Within the preview they can set, read, list and delete limits for the organization and for its workspaces. Only some organizations have this, so the tool treats Console spend limits as an optional feature that stays hidden until access is confirmed.

**Decision.** The tool stores a credential per organization and selects it by organization type before each call.